**`pending_configuration` in a registration response**

`pending_configuration` is the `status.type` of an External Storage right after an Amazon S3 bucket is registered through the Admin API for Enterprise Frontier Safeguards (beta). In that response, `setup_template_version` is `null`, and the `id`, which begins with `estrg_`, is the value to save for later steps.

```json
{
  "type": "external_storage",
  "id": "estrg_01SDCCSbTxrXDpWc1phhtcfK",
  "display_name": "Claude retention",
  "provider_config": {
    "type": "aws",
    "account_id": "111122223333",
    "bucket_name": "acme-claude-retention",
    "region": "us-east-1"
  },
  "status": {
    "type": "pending_configuration"
  },
  "setup_template_version": null,
  "created_at": "2026-10-08T17:00:00Z",
  "updated_at": "2026-10-08T17:00:00Z"
}
```